**Q: I put one of our own environment variables in a workspace folder path for Claude Desktop on 3P and the folder never appeared. I assumed any variable would expand. Doesn't it?**

No. In Claude Desktop on 3P (third-party), paths in `allowedWorkspaceFolders`, the managed key that lists the folders Claude can use, expand only a fixed set of tokens. A path may start with `~` or one of these, each expanded per user:

- `%OneDrive%`
- `%OneDriveCommercial%`
- `%OneDriveConsumer%`
- `%APPDATA%`
- `%LOCALAPPDATA%`
- `%USERNAME%`
- `%XDG_DOCUMENTS_DIR%`

Any other variable adds no folder, which explains what you saw. The same happens when a supported variable is unset for a given user: that entry adds no folder for them. Replace your variable with one of the supported tokens or write out the absolute path.